When `ls /` fails inside a sandbox of the anthropics/claude-quickstarts OpenShell demo for Claude Managed Agents, the cause is that NVIDIA OpenShell lets a process open only listed paths, and anything unlisted cannot even be read. Editing the list does not help a sandbox that is already up, since file rules are locked from the moment it starts and only a new sandbox picks up different ones. That list of openable paths is the `filesystem_policy` part of `policy.yaml`.